# Worked example: an inspection-report tool meets four Claude API size rules

A developer builds a tool that sends site photographs and long written reports to the Claude API and asks for a summary. Four failures appear in turn.

**Attempt one: 413.** The request holds full-resolution photographs and fails with `request_too_large`. A 413 means the request body is over the maximum size or the image data is too large. The developer compresses and resizes the images. Truncating conversation history and splitting large documents into chunks are the other ways to shrink the input.

**Attempt two: 400, `prompt is too long`.** The body now fits, but the report text exceeds the model's context window, the amount of input the model can take in. This condition is a 400 `invalid_request_error` and never reaches the tool's 413 handler. The developer sends the report in chunks.

**Attempt three: 400 on `max_tokens`.** Wanting a thorough summary, the developer sets `max_tokens` above the model's limit. That is a validation error, fixed by lowering the number. The same class of 400 covers a tool definition with an invalid schema.

**Attempt four: 400 on the thinking budget.** With extended thinking on, the request contains:

```json
{
  "max_tokens": 4000,
  "thinking": {"type": "enabled", "budget_tokens": 4000}
}
```

`budget_tokens` has to be strictly smaller than `max_tokens`, so equal values fail. The developer reduces the budget. On Claude Opus 5.6, Claude Sonnet 5.6, Claude Opus 5.5, Claude Opus 5, Fable 5/5.1/5.2, Opus 4.8 and Opus 4.7, this `enabled` form is removed and returns a 400 whatever the numbers are; those models take `thinking: {type: "adaptive"}`.